**How long does a system-level instruction sent mid-session last?**

*I'm new to Claude Managed Agents. If I inject operator-level context partway through a session, does it cover just one turn? I was planning to resend it with every user message.*

Resending is unnecessary. In Claude Managed Agents (beta), you give the agent privileged system-level context by sending the session a `system.message` event. That context applies to the accompanying turn and to all subsequent turns.

For example, if you send a `system.message` saying that the user's timezone is America/New_York, the context is in effect for that turn and for every later turn of the session.

The event works only on a supported model. If the agent's primary model lacks mid-conversation system injection, the API rejects the event with a validation error.